Help desk tickets arrive after a network lockdown: Claude Desktop opens and answers questions, but small images are missing and previews never load. The technician, Mei, is also asked whether the app has been trying to send usage reports to Anthropic.

For Claude for Government, these are two separate matters. Anthropic-bound telemetry endpoints are not contacted at all, so blocked telemetry does not explain the tickets. The app does reach a group of hosts classed as non-essential services, which are listed under Non-essential services in Required egress paths. When that traffic is blocked, the app still runs, but without icons, previews, and widgets.

Mei can give the network team a clear choice. They can allow the non-essential service hosts to restore those elements, or leave the block in place and tell users that the app will run without them.